CodeWords, the Claude-based workflow automation platform from Agemo, can handle complex scenarios as well as simple ones. One example is a multi-source knowledge aggregator, an automation that brings together data from several systems. In this case it combines Jira, internal documentation, Salesforce and Supabase in order to answer support tickets directly in Slack.